**Our native app opens our own web login page, which has a Sign in with Claude button. How should the page hand the result back to the app?**

With Sign in with Claude (beta), that page has to behave as the app's OAuth server, following [RFC 8252](https://www.rfc-editor.org/rfc/rfc8252). The app supplies its own `state` and PKCE code challenge. The page gives back nothing but a single-use code, delivered only through a redirect to a registered URI that the app receives on the device. Match the URI exactly; only a local URI's port may vary.

On return, the app checks `state` and redeems the code using its verifier. Should an HTTPS URI land in a browser, its server discards the code and redirects to an error page.